**Q: `Anthropic::Beta::BetaSkill` is the thing with `skill_id`, `type` and `version` that a message container refers to, right?**

It was, up until version 1.67.0 (2026-08-27) of the Anthropic Ruby SDK. That release renamed the beta Messages container skill reference, the class holding `skill_id`, `type` and `version`, to `Anthropic::Beta::BetaContainerSkill`.

The old name was reused for something else. `Anthropic::Beta::BetaSkill` now names the Skill object that `client.beta.skills.create`, `retrieve` and `list` return, and it replaced `SkillCreateResponse`, `SkillRetrieveResponse` and `SkillListResponse`.

When you upgrade to 1.67.0 or later, check each mention of `BetaSkill`. Those that mean the container reference become `BetaContainerSkill`, and mentions of the three response classes become `BetaSkill`.